**Interview questions on Claude thinking, with strong and weak answers**

These questions suit a candidate who will maintain an application on the Claude API. Thinking is Claude's reasoning before a reply, and it appears in a response as thinking blocks.

**"To shrink our database, may we discard thinking blocks?"**
*Weak:* "Yes, they're only for display." *Strong:* "It depends on the turn. While Claude is in a tool loop, calling tools and receiving results, we have to store the blocks and return them. On other turns returning them is optional but recommended, since the models that keep earlier blocks use that reasoning."

**"A conversation is about to switch to another model. What do you do with the old blocks?"**
*Weak:* "Rewrite or strip them so the new model doesn't choke." *Strong:* "Send them as they are, and do the same when the platform changes. The API removes any block that the model can't read, and that block isn't billed."

**"The system prompt has no 'think step by step' line. Is that a bug?"**
*Weak:* "Yes, add it." *Strong:* "No. With thinking in use, the starting point is a prompt without that instruction, because thinking does the job."

**"Claude gave the wrong opening hours for a shop it has no information about. Would more thinking help?"**
*Weak:* "Yes, it just needs longer." *Strong:* "No. Thinking contributes no facts that Claude is missing. This is also a lookup, the sort of task that gains little and that Claude thinks little about."